**`tool_choice="required"`: supported on Claude via the OpenAI SDK or not?**

It depends on the model. Claude's OpenAI SDK compatibility layer supports `tool_choice`, the field that controls whether the model must call a tool, but with limits. On some Claude models, either way of forcing a call returns a 400 error: setting `"required"`, or naming a specific function. For those models, send `"auto"` instead, which doesn't force a call. If a comparison harness runs one request across several Claude models and only some of them fail with a 400 error, a forced `tool_choice` is worth checking, and switching it to `"auto"` removes that cause.